Ingrid is contributing two specialists to her team's copy of Anthropic's Agent SDK workshop (anthropics/agent-sdk-workshop). One is useless without certain groups of tools, and so far she has recorded that in a code comment that colleagues skip. The other, a translator, needs no tools at all.

The workshop has an optional Python dict for this, `SUBAGENT_REQUIRES`. Its keys are the names of sub-agents (specialists the main agent delegates to), and each value lists the tool categories that sub-agent needs to be useful. Ingrid enters the category names for her first specialist. The translator gets an empty list:

```python
SUBAGENT_REQUIRES: dict[str, list[str]] = {
    ...
    "translator": [],  # no tool deps — works from prompt alone
}
```